**This tag key takes any value, and another Claude project already uses the one I sent. So why `tag_value_archived`?**

"Any value" has an exception. The key accepts anything except the archived values on its list, and yours is one of them. Update Project Tags in the Claude Admin API (`POST /v1/organizations/apps/projects/{claude_project_id}/tags`) answers with HTTP 400 and `tag_value_archived` in `error.details.error_code`.

The other project is no contradiction: only a project that already has an archived value can keep it, while a project that lacks it can't take it on. Choose a different value for this project. The project tags API is in beta for eligible Claude Enterprise organizations.